A city-council tracker wants two outputs from one 200-page budget proposal: a resident-friendly summary and a list of transit items. Neither is urgent, and the Python developer would rather not pay full price for the long text twice.

The Message Batches API with prompt caching fits. Each `Request` gets its own `custom_id` and repeats the same `system` blocks, with `cache_control` on the document block. This example uses Claude Opus 5.6:

```python
import anthropic
from anthropic.types.message_create_params import MessageCreateParamsNonStreaming
from anthropic.types.messages.batch_create_params import Request

client = anthropic.Anthropic()

system = [
    {"type": "text", "text": "You explain municipal budgets clearly."},
    {
        "type": "text",
        "text": "<the full budget proposal>",
        "cache_control": {"type": "ephemeral"},
    },
]

tasks = {
    "summary": "Summarize this budget for residents.",
    "transit": "List the transit spending items.",
}

message_batch = client.messages.batches.create(
    requests=[
        Request(
            custom_id=custom_id,
            params=MessageCreateParamsNonStreaming(
                model="claude-opus-5-6",
                max_tokens=1024,
                system=system,
                messages=[{"role": "user", "content": prompt}],
            ),
        )
        for custom_id, prompt in tasks.items()
    ]
)
```

Identical blocks increase the likelihood of cache hits. Hits stay best-effort, because batch requests are processed asynchronously and concurrently.